**I've barely used Claude Code this month, yet I'm told my request "exceeds your group's budget". How can I be over?**

That message concerns your group's pooled budget. It comes from the Claude apps gateway that Claude Code connects through, and it means the pooled budget is used up. It is a separate message from the gateway's `spend limit reached`. The full text looks like this:

```text
This request exceeds your group's budget. Ask your organization's admins to raise it, or try again after it resets on November 1 at 00:00 UTC.
```

Follow the steps it names: ask your organization's admins to raise the budget, or try again after the reset shown, which in this example is November 1 at 00:00 UTC.